**Our script revokes an MCP server from a running session in two steps: one update for the server, then another for its tools. Will that still work on self-hosted Claude Managed Agents 0.20.0?**

No. On 0.20.0, removing an MCP server from a session means making two changes in a single update: remove the MCP server and remove its toolset together. An update that leaves one of them behind returns a `400` error, so your first step would fail.

The failure matters beyond the error code, because the agent keeps its access to that server after a rejected update. Merge the two steps into one request, and have the script treat a `400` as "access not revoked" instead of logging it and moving on.